To avoid interfering with the user's computer, a Skill that needs an additional package should keep the installation local and leave global installs alone. That guidance applies to Agent Skills, the bundles of instructions and scripts that Claude loads on demand, when they run in Claude Code. It is a different rule from the one on the Claude API, where Skills cannot install new packages during execution at all.